The Recording & Transcription guide, part of the partner-built Zoom plugin for Claude in the GitHub repository anthropics/knowledge-work-plugins, warns that Zoom cloud recordings are not kept forever. It states that recordings auto-delete based on account settings and gives the range as 30-120 days. Because the account's settings decide the exact period, no single deadline applies to every account. The guide's instruction is to download recordings and archive them before expiration.